**When an AWS credential helper stalls in Claude Code**

Suppose a `credential_process` helper pauses for input that has no way of reaching it while Claude Code is gathering credentials for Amazon Bedrock. Claude Code gives the chain resolve that populates its credential cache 60 seconds, unless `CLAUDE_CODE_AWS_CHAIN_RESOLVE_TIMEOUT_MS` raises the limit. Once the time runs out on a stuck step, the request fails and reports `AWS default-chain credential resolve timed out`.